Which names should be searched for? That is the question facing the maintainer of a chess-coaching site, who has chosen to upgrade to the `anthropic` Python SDK 1.x by editing imports and wants a checklist for code that receives objects back from Claude calls.

The SDK now returns types from `httpx2`, the API-compatible fork of `httpx`. Four class names need updating wherever an `isinstance` check or an annotation applies to something the SDK handed out:

| 0.x name | 1.x name |
|---|---|
| `httpx.Response` | `httpx2.Response` |
| `httpx.Request` | `httpx2.Request` |
| `httpx.Headers` | `httpx2.Headers` |
| `httpx.URL` | `httpx2.URL` |

Attribute reads on these objects need no edit, since the attributes are identical. A module that also uses `httpx` to reach other services can import both packages and switch only the SDK-related names. A module that uses `httpx` solely for the SDK can write `import httpx2 as httpx` and leave the rest alone.